**`try`/`catch` around a single-shot `query()` in the Claude Agent SDK**

A single-shot `query()` that yields an error result then throws in TypeScript, or raises in Python. Wrapping its loop in `try`/`catch` (Python: `try`/`except`) contains that exception, so code placed after the loop still executes. A typical follow-up is a `/compact` query that summarizes the same conversation.

```typescript
import { query } from "@anthropic-ai/claude-agent-sdk";

try {
  for await (const message of query({
    prompt: "Explain what this project does",
    options: { maxTurns: 2 }
  })) {
    if (message.type === "result" && message.subtype === "success") {
      console.log(message.result);
    }
  }
} catch (error) {
  console.error(`Session ended with an error: ${error}`);
}
// A follow-up query here still runs
```